**Which systems can Unblocked pull context from?**

The Claude marketplace listing for Unblocked names eleven services that it connects to: GitHub, GitLab, Slack, Microsoft Teams, Jira, Linear, Confluence, Notion, Google Drive, Sentry and Datadog. The list ends with "and more," so those eleven are not presented as the complete set. Unblocked describes itself as a context layer for agentic software development, and it says that it connects context scattered across code, messaging platforms, issue trackers, documentation, and product and production data. A team that uses GitLab, Microsoft Teams, Jira and Confluence, for example, would find all four among the named connections.